Placeholders like `REPLACE_WITH_AGENT_ID` are scattered through the config templates of a translation-agency portal, and a find-and-replace step fills them in after each Claude API resource has been created in the right order by hand.

`ant apply` (CLI 1.30.0 or later) makes both chores unnecessary. Wherever the API expects another resource's ID, a file can give the relative path to that resource's file. In the frontmatter of a deployment under `deployments/`:

```yaml
agent: ../agents/reviewer.md
environment_id: ../environments/cloud.yaml
```

The two paths are sent in the forms that their fields take: `agent` goes out as `{type: agent, id, version}`, and `environment_id` goes out as the environment's ID. The command determines the dependency order, creates the agent and environment before the deployment that names them, and substitutes the real IDs.

```bash
ant apply .
```